**Q: What do the blue, black and green numbers mean in a workbook from the datapack-builder skill?**

They mark what kind of content a cell holds. The datapack-builder skill in Anthropic's Investment Banking plugin takes these font colors from the xlsx skill, the skill it uses for Excel work, and makes them mandatory:

- Blue text (RGB 0,0,255) is for all hardcoded inputs, such as historical data and assumptions. It is not for normal text.
- Black text (RGB 0,0,0) is for all formulas and calculations.
- Green text (RGB 0,128,0) is for links to other sheets.

These font colors apply whether or not the workbook uses any background fill.